A paralegal receives a contract from the other side with many points to revise, and she worries that a marked-up copy could miss some of them. The docx skill, a set of custom instructions for Claude that Anthropic's November 19, 2025 article on creating Skills uses as an example, has a redlining workflow for document review. Redlining here means recording edits as tracked changes. The workflow lets Claude plan comprehensive tracked changes using markdown before implementing them in OOXML, working on the XML files inside the .docx. The skill flags one point in capitals: "CRITICAL: For complete tracked changes, you must implement ALL changes systematically." Its decision tree makes redlining the recommended default for someone else's document and required for legal, academic, business, or government documents, which includes her contract.